**I've shipped plenty of C++ with CMake. Why does the Zoom plugin's Windows Meeting SDK skill insist on a plain Visual Studio project?**

The `zoom-meeting-sdk-windows` skill, in the partner-built Zoom plugin of Anthropic's knowledge-work-plugins repository, gives five reasons for preferring a native `.sln` + `.vcxproj` over CMake. It says the format is more standard and familiar for Windows C++ developers, and that a double-click on the `.sln` opens it in Visual Studio immediately. Include directories, library directories and preprocessor defines are easier to see and edit in the Property Pages UI. No extra CMake tooling or configuration step is required. Finally, the skill considers such projects friendlier and easier for developers to understand and maintain.